Two engineers building a question-answering tool for appliance repair manuals disagree. One wants the search to return only passages that are certainly on point. The other would accept some extra text so that nothing important is left out.

The Claude Cookbook's retrieval augmented generation (RAG) guide frames this as the balance between precision and recall. Precision is the share of retrieved chunks that are relevant, and recall is the share of all correct chunks that were retrieved. The two often trade off, and the optimal balance depends on the specific use case, so neither engineer is right in general.

Still, many RAG systems prioritize high recall, because LLMs can filter out less relevant information while generating the answer. The guide's own system leans that way by retrieving a minimum of 3 chunks per query. The pair can measure both metrics on their manuals and choose a balance for their technicians.